A Java developer who cancels a Claude Message Batch (a set of Messages API requests processed asynchronously) and logs the response may wonder which status will appear. With the Claude Java SDK, the cancel call on `client.messages().batches()` returns a `MessageBatch`, and calling `processingStatus()` on that object shows `canceling`. This differs from `MessageBatch.ProcessingStatus.ENDED`, the status that a completion polling loop waits for.

```java
MessageBatch result = client.messages().batches().cancel(batch.id());
System.out.println(result.id() + " " + result.processingStatus()); // status: canceling
```